An apprentice-training app for locksmiths wants to pass declined questions from `claude-opus-5-5` to another model, and its developer is unsure where a response records the decline and whatever the second request needs.

All of it sits in `stop_details`. Under the fallback credit beta on the Claude API (header `fallback-credit-2026-07-01`), three fields matter. `type` equals `"refusal"` on a refused response. `fallback_credit_token` holds the token that gets a retry on another model billed at cache read prices. `fallback_has_prefill_claim` tells the code whether to try continuing the partial response. Python code confirms that `stop_details` is present before it reads any of them:

```python
details = response.stop_details
if details and details.type == "refusal":
    token = details.fallback_credit_token
    try_continuation = details.fallback_has_prefill_claim is not False
```

The token itself can be missing from a refusal, so it gets its own check before use. The flag rules out continuing only when it is explicitly `false`.